**First Agent Skill with more than one reference file. What principle should decide the folders, and how do I know it worked?**

Organize for discovery, which means structuring directories by domain or feature. A Skill that covers finance and sales could use `reference/finance.md` and `reference/sales.md`, where each path shows the subject it covers. A layout such as `docs/file1.md` and `docs/file2.md` is the kind to avoid.

To find out whether it worked, test the file access patterns. Send real requests and verify that Claude can navigate the directory structure. If Claude reads files in an order you didn't anticipate, the structure might be less intuitive than you thought. If it fails to follow a reference to an important file, the link might need to be more explicit or prominent.